User profiles on Claude Platform, which identify each end customer's traffic to Anthropic, are created in the organization that serves those end customers. They are meant for customers, so your own usage of the Claude API doesn't need one. Whether your own usage should have an organization of its own is a separate question. Ask your account team, or Anthropic support if you don't have an account team.